**Workflow runs outlast an interrupt**

Workflow runs that are open in a Claude Managed Agents (beta) session are not ended by a `user.interrupt` event, however many there are. An interrupted turn normally concludes with a `session.status_idle` event. A run that's still running can hold the session in the `running` status, though, and in that situation the idle event might never be emitted for the interrupt.